A replay is the recovery step for a Claude message thread that the API can't continue: the full conversation, taken from your own copy, goes into a new create request. Message threads are the Messages API beta with header `message-threads-2026-08-12`. A replay needs one cleanup when your code placed `cache_control` breakpoints on message blocks. Strip them from the earlier messages and keep a single one on the last block. A request with `thread` can carry at most 4 breakpoints, counting the top-level one and those on `system` and `tools`.